`Not uploading this working tree:` is text in an error that Claude Code prints when `claude --cloud` can't upload your local repository as a bundle on macOS, Linux, or WSL. The upload on those platforms needs git 2.31 or later and a checkout layout it supports. When a checkout falls short, Claude Code doesn't start the cloud session, and the error names the cause and says what to change. For git older than 2.31, update git and retry.